An office administrator at a growing design agency spends part of every month getting new hires set up with software and chasing separate subscription receipts. Now the agency wants Claude for its staff, and he dreads adding another tool to that routine.

The Claude Team plan, announced by Anthropic on May 1, 2024, introduced administrative tools for controlling user management and billing management. Anthropic said the tools make onboarding easier and mean less overhead. For the administrator, managing who is in the agency's Claude workspace and managing what the agency is billed are both handled through the Team plan's admin tools. Anthropic listed this feature as "Admin tools and billing management."